**A readable name, a company search tool and server skills**

A platform engineer at a publisher distributes an MCP server to Claude Desktop users. Editors keep asking what its cryptic name means, so he has been sending an explanatory email. The server also has its own search tool and offers skills.

The managed setting `managedMcpServers`, which holds the MCP server entries that an administrator configures, gained three fields in Claude Desktop v20.24353.0 (2027-01-05). `displayName` sets the name that users see, so he can label the entry "Newsroom Archive". `replacesBuiltinTools.WebSearch` names the tool of that server that runs Claude's web search. `skillsEnabled` lets Claude use the skills that the server offers.

Two conditions apply to `skillsEnabled`: it is for remote entries, and it is off by default. His server is remote, so he has to turn it on before Claude can use those skills.